**Q: Replit revenue growth with Claude: any numbers?**

According to Anthropic's customer case study on Replit, the company grew its annual recurring revenue from $1M to $240M as its AI-native platform scaled. Annual recurring revenue is the yearly value of a company's ongoing, repeating income. The case study lists this growth among the things Replit achieved with Claude, next to reaching 50 million+ users and building Agent 4, its AI agent for creating software from natural-language descriptions. Replit uses Claude on Google Cloud's Agent Platform and chose it as the model underlying its agent in 2024.